**Letting `/copy` reach the clipboard in iTerm2**

For Claude Code's `/copy` command to write to the system clipboard in iTerm2, the setting "Applications in terminal may access clipboard" in Settings → General → Selection is what gets enabled. Claude Code can switch it on for you, and it recognizes iTerm2 even from within a tmux session. The command that does so is `/terminal-setup`. Once it has run, iTerm2 needs to be restarted before the new setting applies.